An OAuth token endpoint may ask a self-hosted Claude Managed Agents server for a client secret before issuing a short-lived model gateway token. With the `oauth_exchange` supplier, store the secret in a file and give its path in `inference.credentials.exchange.auth.secret_file`. Supply the server's OAuth client ID in `inference.credentials.exchange.client_id`, which is mandatory any time `exchange.auth` is configured. Then pick the method, `client_secret_post` or `client_secret_basic`, in `inference.credentials.exchange.auth.type`.